**The tool-use conversation loop in the Claude API**

A tool-use conversation loop is the part of an application that keeps calling Claude through the Claude API until Claude stops requesting tools. A tool is a function in your own code that Claude can ask you to run. Each pass through the loop sends the conversation to Claude and handles any tool requests in the reply. Once a reply contains no request for a tool, Claude has its final response ready for the user and the loop ends.